**`pause_turn` with server tools and Resumable Messages**

A `pause_turn` response on a request that enables Resumable Messages (Claude API beta, header `resumption-2026-10-08`) has `stop_details.resumption` and no incomplete block. Resume it with its token. The API then runs each server tool call that has no result, apart from skipped calls.

```json
"resumption": { "type": "enabled", "token": "Er0BCkYIBxgC..." }
```

When any response of the turn returned a `container` object, every resuming request needs the latest container ID.